**Q: How does cubic suggest a team judge it against other code review tools?**

By trying it and comparing. Allis Yao, co-founder of the Claude-powered code review platform cubic, said in Anthropic's case study on the company: "We tell customers to do a two-week free trial and compare us against competitors." She treated the purchasing decision as the evidence that matters, saying, "The real data is when people choose to buy us over other tools." On review quality, Yao added her own claim about results: "We're catching more bugs and there's fewer false positives." A false positive in code review is a flagged problem that turns out not to be one.